**Delba de Oliveira's six steps for creating a verification loop**

Delba de Oliveira's July 22, 2026 article gives this process for building a verification loop, a cycle in which Claude checks and fixes its work, in Claude Code:

1. Pick the manual follow-up you did most often this week.
2. Try the built-in /verify skill first.
3. Write the procedure in plain English, as for a new teammate on day one.
4. Hand it to skill-creator, or drop the markdown file in `.claude/skills/` yourself.
5. Invoke it on a new task, confirm the check runs, and iterate if needed.
6. Experiment with skill chaining for an end-to-end verification flow.